**How to request a JSON summary of a web article from Claude in Python**

These steps follow the article summarization example in the Claude Cookbook recipe "Extracting structured JSON using Claude and tool use" (April 3, 2024), which uses the Anthropic Python SDK.

**1. Install the libraries and create the client.** Run `%pip install anthropic requests beautifulsoup4`, then:

```python
import json
import requests
from anthropic import Anthropic
from bs4 import BeautifulSoup

client = Anthropic()
MODEL_NAME = "claude-haiku-5-5"
```

**2. Get the article text.** Download the page with a timeout of 30, parse the HTML, and join the text of every paragraph element into one string.

```python
url = "https://www.anthropic.com/news/third-party-testing"
response = requests.get(url, timeout=30)
soup = BeautifulSoup(response.text, "html.parser")
article = " ".join([p.text for p in soup.find_all("p")])
```

**3. Describe the summary as a tool.** Create a list named `tools` containing one tool called `print_summary`. Its `input_schema` defines five properties: `author` is a string, `topics` is an array of strings, `summary` is a string, `coherence` is an integer from 0 to 100 inclusive, and `persuasion` is a number from 0.0 to 1.0 inclusive.

**4. Write the prompt.** Put the article between XML-style `<article>` tags and finish with a sentence that names the tool.

```python
query = f"""
<article>
{article}
</article>
Use the `print_summary` tool.
"""
```

**5. Send the request.** The call passes the model, a `max_tokens` of 4096, the tool list and a single user message.

```python
response = client.messages.create(
    model=MODEL_NAME, max_tokens=4096, tools=tools, messages=[{"role": "user", "content": query}]
)
```

**6. Print the result.** The summary is the `input` of the `tool_use` block named `print_summary` in `response.content`. Once that value is stored in `json_summary`, display it with `print(json.dumps(json_summary, indent=2))`.